# Flashcards: Workflow Run States and Results

The deck covers Claude Managed Agents, in beta on the Claude API, Claude Platform on AWS, and Claude Models on Google Cloud (Anthropic managed). A workflow run is one execution of a program that an agent writes to run many agents.

**Front:** Which two events mark the span in which a run is open?
**Back:** `workflow_run.created` begins it, and `workflow_run.status_ended` finishes it.

**Front:** Is a paused run open?
**Back:** Yes. Running and idle runs are both open.

**Front:** What can arrive between the first and last events?
**Back:** `status_running` for work starting or resuming, `status_idle` for a pause, `phase_started` and `phase_ended` for stages, and `error`, each with the `workflow_run.` prefix.

**Front:** Which field of `workflow_run.status_idle` explains the pause?
**Back:** None. The event gives no reason.

**Front:** Does each pause produce an event?
**Back:** A pause at the session's budget does. One that follows an interrupt might produce nothing.

**Front:** What happens to an idle run when its session is archived?
**Back:** It ends, as a running run would, with `{"type": "stopped"}`. The agent gets no turn to read the outcome after an archive or a termination.

**Front:** You see `{"type": "stopped"}`. Who stopped the run?
**Back:** The event doesn't tell you. The agent may have stopped it, or the session may have been archived, and you shouldn't treat those as the only causes.

**Front:** A workflow started more agents than its limit allows. What is the error type?
**Back:** `thread_limit_error`.

**Front:** When does `unknown_error` appear?
**Back:** When the server couldn't continue the run, or when the run went over one of the server's other limits on workflows.